The owner of a small home-decor shop is ready to let Claude work in her Faraday account and has started hunting for a long secret string to paste in, as she has done for other tools. She doesn't need one.

The Faraday connector, which lets Claude configure and operate an account on the Faraday customer context platform, authenticates with OAuth 2.0. On first use, Claude opens a browser, where she signs in to Faraday and authorizes access. The connector's listing states that no API keys are stored in Claude.

She needs a Faraday account to complete this step. The listing adds that every tool works only within the account she authenticates as, so she signs in with the shop's account.